An analyst at a large company sees a friend using Claude in the browser and wants the same thing at work. The steps to start with Claude in Chrome are short: install it from the Chrome Web Store, sign in, and open the side panel. Her company is on an Enterprise plan, though, and there Claude in Chrome is off by default. An admin has to turn it on, and admins can also limit it to approved domains. If the extension doesn't work for her after installing it, the next step is to ask her admin, who can follow Anthropic's admin setup guide to enable it and decide which domains it may use.